Tomás, a mobile developer, shuts his laptop at five to catch a train. A check on his pull request usually fails ten minutes later, and his home-made repair script only runs on his own machine. He wants to know whether something could work on the failure elsewhere, and where he would see the result.

PR Steward, an agent in public beta on Claude's Team and Enterprise plans, does its work in a cloud session. The flow has three steps. It picks up a problem on GitHub, which can be a failing check, a review comment, or a merge conflict. It works on that problem in the cloud session. Then it reports back on the pull request itself, where its commits and replies appear.

Tomás reads the outcome on GitHub. For a failing check, PR Steward attempts a fix when the cause is in code that his pull request touches.